A knitting app checks a user's swatch against the pattern's reference photo. The developer currently pastes both pictures into one wide collage before sending it to Claude.

The collage step can go. The Claude API takes multiple images in one `user` message and Claude analyzes them jointly, which suits comparisons, differences and sequences such as document pages. A short text label before each `image` block gives it a name for the question and for later turns. In the Python SDK:

```python
client = anthropic.Anthropic()
message = client.messages.create(
    model="claude-opus-5-6",
    max_tokens=1024,
    messages=[
        {
            "role": "user",
            "content": [
                {"type": "text", "text": "Image 1:"},
                {
                    "type": "image",
                    "source": {
                        "type": "base64",
                        "media_type": "image/png",
                        "data": pattern_data,
                    },
                },
                {"type": "text", "text": "Image 2:"},
                {
                    "type": "image",
                    "source": {
                        "type": "base64",
                        "media_type": "image/png",
                        "data": swatch_data,
                    },
                },
                {"type": "text", "text": "How do the stitches in Image 2 differ from Image 1?"},
            ],
        }
    ],
)
```

Here `pattern_data` and `swatch_data` hold the base64-encoded photos, and the question comes last.